**When a `predefined_agents` reference gets its version**

Each reference in a `predefined_agents` list, found under `subagents` or `workflows` in an agent's `multiagent` block, points at one version of another agent in Claude Managed Agents (beta). That version is set when the listing agent is created, and it's set again whenever an update to the listing agent includes the list. A reference that omits `version` is set to the latest version at that moment. It doesn't follow versions created later.